**Why was `/compact` cheap while I was working, but expensive when I came back to an old Claude Code session?**

The difference is whether the prompt cache was still warm. Claude Code produces the summary with a separate request containing your system prompt, tools and the history being summarized, followed by a summarization instruction. Mid-session, that request reads your prefix from the cache, so it costs a fraction of what the context size suggests and most of the time goes to generating the summary.

Once a break outlasts the cache lifetime, nothing remains to read, and the history is reprocessed as uncached input. Resuming an old session is therefore when `/compact` costs the most. Either way, the following turn only caches the much shorter history.